Sizing a job queue for a warehouse-inventory assistant requires the full set of caps on its Claude workspace. The developer's Python script sees only the two values someone customized and fills in the rest by hand.

The Rate Limits API can return everything that applies in one call. Adding `include_inherited=true` to `/v1/organizations/workspaces/{workspace_id}/rate_limits` brings in values inherited from the organization alongside the workspace's overrides. In the Anthropic Python SDK, with an Admin API key in `ANTHROPIC_API_KEY`:

```python
import anthropic

client = anthropic.Anthropic()

rate_limits = client.organization.workspaces.rate_limits.list(
    "wrkspc_01JwQvzr7rXLA5AGx3HKfFUJ",
    include_inherited=True,
)

for entry in rate_limits:
    for limit in entry.limits:
        print(f"{entry.group.type} {limit.type}: {limit.value} ({limit.source.type})")
```

Iterating over the result fetches further pages automatically, so the script needs no paging logic. Each limit's `source.type` says whether the number is a `workspace` override or an `organization` value.